### One link, please: contract summarization with Claude plus search across many contracts.

Open the summarization recipe in the Claude Cookbook: https://platform.claude.com/cookbook/capabilities-summarization-guide

It covers both needs. For contracts, it contains a fully implemented, code-based example of using Claude to summarize them. For search, find the part on summary indexed documents, which gives further details and a code example. That technique is an advanced retrieval-augmented generation (RAG) approach in which Claude summarizes each document in a corpus concisely and then ranks each summary by its relevance to the query.